**Health Connect setup required by Claude for Android**

Health Connect, Android's central store for health and fitness data, is how Claude for Android reads health information. For data to show up, Health Connect must be installed and the user's fitness apps must be connected to it. Claude also needs access to the relevant data types, granted in Settings > Apps > Health Connect > App permissions > Claude. The integration is in beta on Pro, Max, and Ultra plans, for US users on Android 14 or later.